**What should I check before shipping Claude Haiku 5.5 at `xhigh` or `max` effort?**

Three things.

1. **Evidence.** Effort controls how much the model thinks, which drives quality, latency and cost. Use the top two levels on Claude Haiku 5.5 only where your evals show a quality gain.
2. **The alternative model.** At those levels, compare performance, cost and speed with Claude Sonnet 5.6.
3. **The thinking setting.** Claude Haiku 5.5 returns a 400 error for `thinking: {"type": "disabled"}` at `xhigh` or `max`. Use adaptive thinking by omitting the `thinking` field (`Thinking` in C# and Go) or by naming it, as in these Messages API fields:

```json
{
  "model": "claude-haiku-5-5",
  "thinking": {"type": "adaptive"},
  "output_config": {"effort": "xhigh"}
}
```